No universal default exists for a typical response or motion in EOIR immigration court, so the NTA or order has to be read and nothing assumed. Two other immigration deadlines do have rough windows. Asylum filing runs about a year from the most recent entry under 8 USC § 1158(a)(2)(B), with exceptions. Reconsideration before EOIR runs about 30 days after the final order under 8 CFR § 1003.23(b)(1), subject to confirmation. This guidance comes from the federal plausibility table in Anthropic's legal-clinic plugin.